**`earlierNames: true` renames the Service used for `closed` mode**

`earlierNames: true` in the server values file of a self-hosted Claude Managed Agents install on Kubernetes means that the server's Service is named `cma-onprem`, not `cma-server`. This matters when you set `egress.mode: closed`, where sandboxes have no DNS and need the server's IP address. Put `cma-onprem` in two places: the `name` value under `egress.closed.hosts` in `cma-values.yaml`, and the Service argument of the command that prints the address:

```bash
kubectl -n cma-server get svc cma-onprem -o jsonpath='{.spec.clusterIP}'
```